# Worked example: rolling out AWS sign-in to a team

An admin wants every analyst to use Claude Desktop on 3P (Claude Desktop with third-party inference) with the company's Claude Platform on AWS workspace, each signing in as themselves through IAM Identity Center.

She first creates a permission set in the IAM Identity Center console with this inline policy, swapping in her own workspace ARN, and assigns it and the analysts to the AWS account that has the workspace:

```json
{
  "Version": "2012-10-17",
  "Statement": [
    {
      "Effect": "Allow",
      "Action": [
        "aws-external-anthropic:CreateInference",
        "aws-external-anthropic:CountTokens"
      ],
      "Resource": "arn:aws:aws-external-anthropic:us-west-2:123456789012:workspace/wrkspc_01AbCdEf23GhIj"
    },
    {
      "Effect": "Allow",
      "Action": "sts:TagGetWebIdentityToken",
      "Resource": "*"
    },
    {
      "Effect": "Allow",
      "Action": "sts:GetWebIdentityToken",
      "Resource": "*",
      "Condition": {
        "ForAnyValue:StringEquals": {
          "sts:IdentityTokenAudience": [
            "https://api.anthropic.com",
            "https://platform.claude.com"
          ]
        },
        "StringEquals": {
          "aws:CalledViaLast": "aws-external-anthropic.amazonaws.com"
        }
      }
    }
  ]
}
```

On her own laptop she opens **Developer > Configure Third-Party Inference…**. In the **Connection** section she chooses **Claude Platform on AWS** as **Inference provider** and **Interactive sign-in** as **Credential kind**. She completes the connection fields and adds `claude-sonnet-5-5` under **Models**, since at least one model is required. **Test connection** opens a browser, where she signs in. She clicks **Apply Changes** and **Save & Restart**; when the app asks for sign-in again, she clicks **Sign in with AWS**.

For the other laptops, she reopens the configuration window, clicks **Export**, and deploys the file with MDM. The provider could also have been configured with a bootstrap server or in the Enterprise Admin Console.

Each analyst clicks **Sign in with AWS** on first opening the app. IAM Identity Center's **AWS access portal session duration** setting decides how long those sign-ins last.